**Claude Fable 5.2: capacity and where it runs**

Claude Fable 5.2 was announced by Anthropic on the claude.com changelog, in the same entry as Claude Mythos 5.2. Anthropic positioned Fable 5.2 for the hardest technical work and for the work that runs longest.

Two numbers describe how much text the model handles, both counted in tokens, the units in which a language model reads and writes text. The context window, meaning the amount of text the model can work with at once, is 1M tokens. The maximum output is 128K tokens.

The model reaches customers through Anthropic's own Claude API and through four other platforms. Two of these carry Amazon names and are listed separately: Claude Platform on AWS and Amazon Bedrock. The remaining two are Google Cloud and Microsoft Foundry.

Keeping the two Amazon offerings distinct matters for one feature, computer use. Anthropic instructs anyone who wants computer use with Fable 5.2 to move to the toolset named `computer_toolset_20260801`. It names one platform that doesn't need that toolset, and that platform is Amazon Bedrock. A team running Fable 5.2 with computer use on Bedrock can therefore leave the toolset switch out, while Claude Platform on AWS, the Claude API, Google Cloud and Microsoft Foundry are not named as exceptions.